**The "Session cwd remains" message in Claude Code**

Claude Code includes this statement in a command's result when a command containing `cd`, `pushd`, `popd`, or `chdir` keeps running in the background:

```
Session cwd remains <dir>; directory changes made by the backgrounded command do not apply to subsequent commands.
```

Here cwd means the session's current working directory. The message tells Claude that later commands still run from the same directory as before, whatever directory the backgrounded command moved into.